**Does `end_turn` always mean the agent finished on its own?**

*I log `end_turn` as "completed" for Claude Managed Agents threads that use async tools. A teammate says that's too generous.*

Your teammate is right. With async tools (Managed Agents is in beta, header `managed-agents-2026-04-01`), a thread goes idle with the `end_turn` stop reason in two situations.

In the first, the agent is waiting, none of its scripts is open, and it has nothing left to read. In the second, you interrupted the agent.

Both report the same stop reason, so `end_turn` alone can't separate a thread that ran out of work from one that you cut short. If your logs need that distinction, record when your own code sends an interrupt.